`claude-haiku-4-5-20251001` is the model ID in both of Anthropic's Python content moderation examples, `moderate_message` (a binary verdict) and `assess_risk_level` (a graded verdict). A Haiku model is used there for lower costs. Each function assembles its instructions into `assessment_prompt` and submits that string to the Claude API as the only message, with the `user` role and `max_tokens` set to 200:

```python
client = anthropic.Anthropic()

response = client.messages.create(
    model="claude-haiku-4-5-20251001",
    max_tokens=200,
    messages=[{"role": "user", "content": assessment_prompt}],
)
```